`https://pypi.org/pypi/anthropic/json` returns data about the `anthropic` package, the Python SDK for the Claude API, including its published versions:

```bash
curl -s https://pypi.org/pypi/anthropic/json
```

The versions are the keys of `releases` in the response. Reading them is an alternative to `pip index versions anthropic` for confirming that a 1.x release exists before pinning to it.